**Q: We're moving a Claude API client from Container Apps to Kubernetes on Azure. Will Anthropic see a different kind of token afterward?**

What changes is how the workload obtains its Microsoft Entra ID token. For Workload Identity Federation (WIF) to the Claude API, Container Apps uses the managed identity path, as do VMs, VM Scale Sets, App Service and Functions. Azure Kubernetes Service (AKS) uses Entra Workload Identity instead.

The token presented to Anthropic carries the same things on either path: your tenant-specific Entra issuer, and the managed identity's object ID in both the `sub` and `oid` claims. Your move therefore means setting up Entra Workload Identity on AKS and changing the token acquisition, while the token still identifies the issuer and the identity in the same way.